**Investigating a user-profile message on Google Cloud**

*We tag traffic with user profiles on Claude Models on Google Cloud (Anthropic managed). One of those messages is now in a Safety Case. How do I see what it said?*

Use the message's Transcript file, which you'll find in the workspace's Case bucket if the workspace has one. The beta Safety Cases API can't return it: on this platform, and on Claude Platform on AWS, a message sent with a user profile isn't readable through the API.

Supplying the profile ID doesn't get around this. On both platforms, any message read that includes the `anthropic-user-profile-id` header fails, so keep it off all reads, including reads of messages that have no user profile.